**Porting search limits for a used-camera price checker**

On every Messages API request, a camera-resale tool tells Claude which marketplaces to skip, where the shopper is located and how many searches to allow. The developer is moving it to Claude Managed Agents (beta, header `managed-agents-2026-04-01`) and needs to know which of those settings survive.

Four web search and web fetch fields are the same: `allowed_domains`, `blocked_domains`, `max_content_tokens` and `user_location`. They are now set once, on the `web_search` and `web_fetch` entries of the agent toolset's `configs` array, instead of on every request. The Java and PHP SDKs spell them `allowedDomains`, `blockedDomains`, `maxContentTokens` and `userLocation`; C# and Go capitalize the first letter and call the array `Configs`.

Three fields are not available: `max_uses`, `citations` and `cache_control`. The skipped marketplaces and the location carry over, while the `max_uses` search cap does not.